**Counting how often a session consulted its advisor**

To tally advisor consultations in a Claude Managed Agents (beta) session, event type alone is not enough, because consultations emit the thread events that any other thread emits. What distinguishes them is the agent name. Inspect `agent_name` when handling lifecycle events such as `session.thread_created`, and inspect `from_agent_name` when the advice is delivered. A consultation carries the reserved value `anthropic.advisor` in those fields.